Students who miss Professor Nadia Rahman's evening seminars keep asking for a replay, so the department's developer wants the Linux client to begin recording to the cloud.

For the Zoom Video SDK for Linux, the Zoom plugin's SDK architecture guide in anthropics/knowledge-work-plugins gives three steps: get the recording helper, check permissions, and start recording. A helper is an object obtained from the SDK for one feature, here `IZoomVideoSDKRecordingHelper`.

```cpp
IZoomVideoSDKRecordingHelper* rec = sdk->getRecordingHelper();

if (rec->canStartRecording() == ZoomVideoSDKErrors_Success) {
    rec->startCloudRecording();
}
```

`canStartRecording()` is the permission check. The code compares its result with the error code `ZoomVideoSDKErrors_Success`, and `startCloudRecording()` sits inside the condition so that it runs only when that value comes back. The developer keeps this order rather than calling `startCloudRecording()` directly.